**How to add UI state to an existing email agent feature (TypeScript)**

This procedure follows the design that the UI State and Components Specification proposes for the email agent in `anthropics/claude-agent-sdk-demos`, a Claude Agent SDK demo. UI state is structured data that actions and listeners write and that React components render.

**1. Leave working code alone.** The design is backward compatible. Actions and listeners that exist today continue to work, because every new capability is an addition and none is a breaking change.

**2. Choose a single feature.** UI state is optional and comes into play only when code accesses it explicitly, so features can move over one at a time. This example migrates a meeting calendar.

**3. Define a typed state template.** New state types and new components are meant to be easy for users to add. TypeScript support runs through the whole system, and the template takes the state's type as a generic parameter:

```typescript
export const config: UIStateTemplate<MeetingCalendarState> = {
  id: "meeting_calendar",
  name: "Meeting Calendar",
  description: "Tracks events and meetings",
  initialState: { events: [] }
};
```

**4. Read and write the state.** `ActionContext` and `ListenerContext` both gain a `uiState` object. In this code, `context` is either of the two, and `newEvent` is a parsed calendar invite:

```typescript
const current = await context.uiState.get<MeetingCalendarState>("meeting_calendar");
const events = current?.events ?? [];
await context.uiState.set<MeetingCalendarState>("meeting_calendar", {
  events: [...events, newEvent]
});
```

The `get` method returns `Promise<T | null>`, so the code handles the `null` case.

**5. Attach a component.** Create a `ComponentTemplate` whose `stateId` is `"meeting_calendar"`. The pieces compose from here: a listener fills the state, a component displays it, and an action updates it. `ActionResult` and `ListenerResult` each gain an optional `components` array, which results may omit.